**Design note: measurement inside a Claude-built program workbook**

*Scope.* This note covers the measurement parts of a program design toolkit, the multi-sheet Excel planning workbook that Claude can generate in a chat.

*Why measurement shares a workbook with planning.* Planning documents created separately are hard to keep consistent. In one integrated workbook the evaluation plan aligns with the logic model, resources match activities, and the SWOT analysis drives strategic decisions. Related sections stay coherent after one element is updated.

*Program-level layer.* The Evaluation Framework sheet defines what counts as progress. In Claude Academy's tech workforce example, Claude built it with 12 indicators drawn from four kinds of measure: process, outcome, impact and satisfaction. For every indicator the sheet showed a target, a data source, a collection method, a frequency, a responsible party and a current status. Status was color-coded and tracked with data validation dropdowns whose options were On Track, Needs Attention and In Progress.

*Participant-level layer.* A follow-up request can have Claude design a participant tracking sheet that connects to the evaluation framework. Its fields cover intake data, training progress, certification completion, job placement details and retention milestones. It adds dropdown menus for status and calculates progress toward outcome targets automatically.

*Review constraint.* Both layers rely on features that the chat preview omits. The preview shows basic structure only, without data validation dropdowns, advanced formulas, conditional formatting with color scales, frozen header rows or professional typography. Reviewers should therefore open the actual Excel file.